**Q: I'm new to this and not sure what order to do things in. How do I set up Firefox Control, and where does that secret key come from?**

Start in Firefox. Firefox Control, a Claude marketplace plugin that lets AI assistants work with Mozilla Firefox, depends on a separate Firefox add-on, and the add-on is where the key comes from. The steps run in this order:

1. Install the Firefox add-on from https://addons.mozilla.org/en-US/firefox/addon/browser-control-mcp/.
2. Copy the secret key from the add-on's settings page. That page opens automatically, so you don't have to go looking for it.
3. Paste the secret key into the Firefox Control extension's configuration.

The key therefore travels from the Firefox add-on to the Firefox Control extension.